**Meeting bots (Zoom plugin definition)**

Meeting bots, as defined in the meeting-bots use-case guide of the partner-built Zoom plugin in anthropics/knowledge-work-plugins, are headless applications that join Zoom meetings as participants. Once in the meeting, a bot performs tasks such as recording, transcription, real-time AI processing or automated interactions. The guide names sentiment and summarization as examples of that AI processing. The Zoom plugin itself is a Claude plugin for planning, building and debugging Zoom integrations.